**Checking arguments before running an MCP App tool call**

Tool calls that reach an MCP App view through handlers arrive unvalidated, so the view's code tests them first. A shopping list confirms that the tool is `add_item` and that the item's name is a string. A failed check returns text describing the right way to call the tool, and a passing one changes the rendered UI and returns a confirmation. In the MCP Apps SDK, this TypeScript logic is assigned to `app.oncalltool`:

```ts
app.oncalltool = async ({ name, arguments: args }) => {
  if (name !== "add_item" || typeof args?.name !== "string") {
    return {
      content: [
        { type: "text", text: "Nothing was added. Call add_item with the item's name as a string." }
      ]
    };
  }
  /* update the view */
  return { content: [{ type: "text", text: "Added " + args.name + "." }] };
};
```